`fetch_google_identity_token` is an example Python token provider for Workload Identity Federation on Google Cloud. It builds a request object from `google.auth.transport.requests` and passes it, with the audience, to `google.oauth2.id_token.fetch_id_token`, returning the identity token as a string:

```python
import google.auth.transport.requests
import google.oauth2.id_token

AUDIENCE = "https://api.anthropic.com"


def fetch_google_identity_token() -> str:
    request = google.auth.transport.requests.Request()
    return google.oauth2.id_token.fetch_id_token(request, AUDIENCE)
```

The Anthropic Python SDK receives this function as `identity_token_provider` and exchanges its result for a Claude API access token.